**Q: Is Claude Approvals all-or-nothing? We want it gone from one repo but not from the rest.**

It isn't all-or-nothing. Claude Approvals, the check on GitHub pull requests that reports who still has to approve, can be turned off at three scopes: one repository, a GitHub organization, or your whole Claude organization.

For one repository, you can delete every policy file from the default branch and exclude the repository from your organization policy if you have one. That route needs no Owner or Claude Ship admin. The two wider scopes are handled at **Organization settings > Claude Ship** and take an Owner role or the Claude Ship Admin permission. At any scope, remove **Claude Approvals** from GitHub's required checks before you turn it off, and dismiss Claude's approving reviews afterward.